Reading short-selling signals together is what the ORTEX plugin's marketplace listing says its bundled analyst skill shows Claude how to do. When a user asks, for example, how heavily a stock is shorted, the plugin has a methodology that covers short interest, short-squeeze risk, cost-to-borrow and securities-lending signals, all read from ORTEX data. In the ORTEX plugin for Claude, that methodology is the skill called `ortex-short-analysis`.